**Least privilege, and the errors it produces, in Claude's bash tool**

Claude never touches a shell directly when it uses the bash tool (`bash_20250124`, accepted by all current Claude models without a beta header). It emits a `tool_use` block naming a command, and the developer's application runs that command and answers with a `tool_result` block. Since the application executes whatever is requested, each command has the standing of untrusted input.

Two decisions about the runtime follow. The first concerns location: the session runs somewhere isolated, a container or a virtual machine being the typical choices. The second concerns identity: the process runs as the user with the fewest privileges that still suffice for the job. Consumption is bounded separately, by placing resource limits on the shell process for CPU, memory and disk; `ulimit` is one means of setting them.

A restricted user will sometimes be refused access to a path, and the application has to pass that refusal along. The shell's own wording goes into `content`, and `is_error` is set to `true`, which labels the tool call as failed:

```json
{
  "role": "user",
  "content": [
    {
      "type": "tool_result",
      "tool_use_id": "toolu_01A09q90qw90lq917835lq9",
      "content": "bash: /root/sensitive-file: Permission denied",
      "is_error": true
    }
  ]
}
```

The `tool_use_id` matches the `id` of the `tool_use` block being answered. The same two fields, a message in `content` plus the `is_error` flag, serve for any other failed command and also for the case where the bash session itself breaks.